**Tying all inference in a Workspace to one user profile**

A Claude API Workspace can require that each inference request passing through it names one particular user profile. Requests with no profile, or with another profile, are then rejected. The attachment is permanent: it can't be swapped or cleared, and repeating the identical ID has no effect. Deleting the profile is blocked until all Workspaces holding it are archived. The parameter that creates this link is `user_profile_id` in the beta Update Workspace method.

```
POST /v1/organizations/workspaces/{workspace_id}

{ "user_profile_id": "<ID of the profile to attach>" }
```